The head of IT at an engineering group holds the Owner role in the group's parent Claude Enterprise organization, which is enrolled in Centralized Management. Several divisions have linked organizations of their own. He has been asked to switch on programmatic access to Claude activity and chats, and a colleague told him to wait for the Primary Owner and look in Organization settings.

The feature is the Claude Compliance API, which lets an organization pull activity feed events, chat data, and file content with its own tools. His colleague described the usual route, where the Primary Owner enables it from Organization settings > API. Centralized Management changes both the person and the place: a parent Owner turns the Compliance API on at admin.claude.com > API keys. As a parent Owner, he can go there and enable it himself.